**Reusing past offers as itinovo templates**

A reusable template in the travel-industry CRM itinovo, organised day by day with its services, can be built from material an agency already has. The starting point may be an offer it sold previously (a Word or PDF quote, or an old programme) or the programme of a tour operator it works with. The itinovo CRM plugin for Claude performs this conversion with the skill named offer-to-template.